`/goal`, `/loop` and Stop hooks are Claude Code's three ways to keep the current session running between prompts, and they differ in what starts the next turn. With `/goal`, it begins when the previous turn finishes or, in an interactive session, when an idle check-in or automatic retry comes due. With `/loop`, it begins when a time interval elapses, and this continues until you stop it or the loop ends on its own. With a Stop hook, it begins when the previous turn finishes, and your own script or prompt decides when to stop.